The 24-hour window of Claude API batch processing is an expiry, not a service-level agreement (SLA). Batch results come back asynchronously within that window, and an application should not treat the figure as a delivery commitment to plan a user's wait around. For that reason user-facing work, such as a chat reply or anything shown on screen while a person waits, should stay on synchronous requests. The 50% batch discount fits unattended work: evaluation runs, backfills and scheduled jobs.